To tune what a Claude Managed Agents agent remembers, import content for it, or export what it has written, a developer has two direct routes: the API and the Claude Console. Both allow reading and editing. The unit being edited is a memory, an individual document identified by its path within a memory store, which is the beta feature for persistence across sessions.